**Switching a repo's access level in a Claude Tag Bundle: one request or two?**

One, carrying both lists. A Bundle's write access list (`repositories`) and read-only list (`read_only_repositories`) can't overlap. This Python call moves `acme/api` from write access to read-only:

```python
import anthropic

client = anthropic.Anthropic()

result = client.beta.organization.claude_tag.bundles.repositories.update(
    "capp_011CZkZjLP1cWxj5EtMmdgbq",
    repositories=["acme-labs/*", "acme/web"],
    read_only_repositories=["acme/api", "acme/docs"],
)
```

Each list you send is replaced, so include every entry to keep. The overlap rule also applies to wildcards: to make a repository read-only, replace any `owner/*` entry that covers it. Here `acme-labs/*` can stay, since it belongs to a different GitHub organization. The Claude Tag API is in beta, for Claude Enterprise organizations only.